An education-software team defines a federation rule, a Claude Platform resource that can target a service account, through the Anthropic Terraform provider (`anthropics/anthropic`). A colleague mentions having switched the rule on for a second workspace outside Terraform. The maintainer wants to see that kind of change from the command line.

A refresh-only plan shows a federation rule that someone enabled in another workspace:

```bash
terraform plan -refresh-only
```

Timing limits it. The command shows the change only if no `terraform apply` has run since the change was made. If a teammate applied in between, a clean result doesn't rule out the extra workspace. The maintainer should run the check before the next apply, and afterward run it on a schedule alongside a regular `terraform plan`, which catches other changes made outside Terraform.